`tool_results` is the list that a Python handler for the Claude API bash tool fills while walking through Claude's response:

```python
tool_results = []
for content in response.content:
    if content.type == "tool_use" and content.name == "bash":
        if content.input.get("restart"):
            bash_session.restart()
            result = "Bash session restarted"
        else:
            command = content.input.get("command")
            result = bash_session.execute_command(command)

        tool_results.append(
            {"type": "tool_result", "tool_use_id": content.id, "content": result}
        )
```

`bash_session` is the application's persistent shell. A set `restart` field restarts it, and any other input has its `command` executed. Either branch adds exactly one entry per `tool_use` block, and the complete list is sent in the next `user` message.